**The organization setting Allow "Always allow" for connector tools**

Allow "Always allow" for connector tools is an organization setting that additionally controls whether members can set "Always allow" on write-capable connector tools in Cowork. It is off by default. In a Claude Enterprise organization, grants on custom roles can't override it: even when a role's Connectors tab puts a connector at "Always allow," members can't choose that approval for write-capable tools in Cowork while the organization setting remains off.